**Two families of identifiers in `anthropic_beta_claude_tag_slack_channels`**

The `anthropic_beta_claude_tag_slack_channels` data source in the Anthropic Terraform provider (public beta) lists the Slack channels of a workspace. Its results mix Slack's own identifiers with the identifiers of the channel and workspace objects, and the prefix tells them apart. Each item's `slack` block holds Slack's identifiers, while its `sources` block reports the settings level that each setting's value comes from. All of the attributes below are read-only strings.

| Attribute under `items` | What it identifies | Starts with |
|---|---|---|
| `slack.channel_id` | The channel, in Slack's terms, such as `C0456EFGH` | `C` or `G` |
| `slack.workspace_id` | The workspace the channel is in, in Slack's terms, such as `T0123ABCD` | `T` |
| `sources.enabled.slack_channel.slack_channel_id` | The channel | `slch_` |
| `sources.environment_id.slack_channel.slack_channel_id` | The channel | `slch_` |
| `sources.enabled.slack_parent_channel.slack_channel_id` | The parent channel | `slch_` |
| `sources.enabled.slack_workspace.slack_workspace_id` | The workspace | `slws_` |
| `sources.enabled.slack_grid_channel.slack.channel_id` | The channel under another workspace, in Slack's terms | `C` or `G` |
| `sources.enabled.slack_grid_channel.slack.workspace_id` | The workspace that channel is in, in Slack's terms | `T` |

The grid level differs from its neighbours. The `slack_channel`, `slack_parent_channel` and `slack_workspace` levels carry `slch_` or `slws_` identifiers, whereas `slack_grid_channel` nests a `slack` block with Slack's own pair.

Attribute names alone can mislead. The required argument `slack_workspace_id` takes Slack's identifier, as in `slack.workspace_id`, yet the attribute of the same name under `sources.enabled.slack_workspace` starts with `slws_`. Likewise, the optional argument `slack_channel_id` takes the value in `slack.channel_id` and not the channel object's `id`.